**How do I reject a browser action from inside my `execute` override?**

Use `ToolError`. With the beta browser toolset in the Anthropic SDKs, Python code raises it and TypeScript code throws it, and either one refuses the call.

`execute` is the driver method you override to wrap calls with your own logic, and your override normally passes each call on to the parent's `execute`. The method receives the member name (the individual tool Claude called, such as `navigate`) and that member's input, so your rule can look at both. To stop an action before it happens, place the test ahead of the parent call and raise or throw `ToolError` there when the call fails your rule.